**Re-adding a connector for file transfers on Team and Enterprise**

The connectors directory is where to re-add a connector that can't receive files through file transfers with connectors, Claude's beta feature for exchanging files with apps. In a Team or Enterprise organization, remove the connector and add it again from the directory. Check who has access to it afterward, because removing a connector can reset that.